Devraj, a platform engineer, needs an agent to read a data snapshot during tests and live systems in production, while making the same tool calls in both. Anthropic's article "Don't let infrastructure slow down your agent build" recommends an MCP gateway, one authenticated endpoint in front of all the MCP servers that connect the agent to company systems. The agent gets one URL and a separate credential for each environment. The gateway checks identity, authorizes each tool, logs every call, and picks the route, snapshot or production, based on the credential presented. Each credential belongs in the company's secrets vault. The agent runtime fetches it from there at start, so it is never written into the agent's code or config.